The tres-onboarding skill of the TRES Finance plugin for Claude Code holds no low-level logic of its own. Its instructions compare it to a conductor. At each of its 8 steps, it tells Claude to invoke the dedicated sub-skill by name, read that sub-skill's SKILL.md file and follow the instructions there. The sub-skill handles the details, and Claude's part is to move smoothly between steps and keep the user oriented.